`api_key_scope_missing`, `claude_tag_writes_not_enabled`, `compliance_configuration_restricted` and `organization_level_scoped_api_key_required` are the four error codes that Set Up Slack Channel returns with HTTP status 403. Set Up Slack Channel is the beta Claude Tag API endpoint `POST /v1/organizations/claude_tag/slack_channels`, which sets a Slack channel up for Claude Tag. Each code arrives as the value of `error.details.error_code` in the response body.